"Lay the groundwork" is the opening section of AI Fluency for Scientists (beta) on Claude Academy. It has learners develop a plan before they give an AI their work, covering how they will collaborate with the AI and what data they feel comfortable sharing with it. Learners finish with an understanding of different approaches to collaborating with AI, along with rules for what they want to share.